An engineer porting a meeting bot to Windows has sent a sign-in request to Zoom and wonders where the answer shows up. In the Zoom plugin's Windows Meeting SDK example, it arrives in a listener: a class derived from `IAuthServiceEvent` whose `onAuthenticationReturn(AuthResult ret)` method the SDK calls.

```cpp
class MyAuthListener : public IAuthServiceEvent {
public:
    void onAuthenticationReturn(AuthResult ret) override {
        std::cout << "Auth callback received!" << std::endl;
        if (ret == AUTHRET_SUCCESS) {
            g_authenticated = true;
        }
    }
    // ... other required methods ...
};
```

The listener is registered on the auth service with `authService->SetEvent(new MyAuthListener());`. The global flag `g_authenticated` turns true only on `AUTHRET_SUCCESS`. The class must also implement the interface's other required methods, which the example elides, and the callback fires only while the app is processing Windows messages.